A hospital cafeteria's menu-planning app connects to a supplier's Model Context Protocol (MCP) server. The app's developer, Hana, built a modern-only client, which sends version, identity and capabilities as per-request `_meta` under revision `2026-07-28`. She learns that the supplier's server also accepts older clients and worries that she must add a session handshake.

No handshake is needed. The supplier runs a dual-era server, one that supports both modern versions and legacy versions (`2025-11-25` and earlier, which open with `initialize`). A modern client works with it as it is. Calling `server/discover` is optional. If Hana's requested version is unsupported, the server returns `UnsupportedProtocolVersionError`, and her client retries with a mutually supported version. The server then serves her client statelessly according to that version.